**Asking an MCP server to POST P1 incidents to a URL**

Suppose a Model Context Protocol client wants P1 incidents sent to a proxy endpoint, with a proposed lifetime of 3600000 milliseconds. Under the MCP Events extension (SEP-3415, Final, created 2026-10-05), it sends the message below. Had it wanted the server's default lifetime it would drop `ttlMs`, and to ask for a subscription that never expires it would set that field to `null`. The method carrying these params is `events/subscribe`.

```json
{
  "jsonrpc": "2.0",
  "method": "events/subscribe",
  "id": 2,
  "params": {
    "name": "incident.created",
    "arguments": { "severity": "P1" },
    "delivery": {
      "mode": "webhook",
      "url": "https://proxy.example.com/hooks/client123",
      "secret": "whsec_<base64-of-24-to-64-random-bytes>"
    },
    "cursor": null,
    "maxAgeMs": 300000,
    "ttlMs": 3600000
  }
}
```